Limiting spend in a Claude Managed Agents (beta) multiagent session works through a single shared cap that covers every thread. Costs count toward it at the price of each thread's own served model, and threads pause independently as the cap is reached. This cap is the session budget. Its amount is written in cents, so a $5 cap is entered as "500".